A small analytics team had used Claude Code with the same Opus model on Amazon Bedrock for a long time. In late December 2026 their lead, Grace, updated Claude Code and saw a notice that the model was going away. She needed the date and the way to move on.

The notice came from Claude Code 2.1.353 (December 18, 2026), which added retirement warnings for Claude Opus 4.1. The release gave the model's retirement date on Bedrock as January 8, 2027, and noted that it was retired on Vertex on September 14, 2026.

The dates differ by provider, so Grace's Bedrock team still had a few weeks at that point, while the Vertex date had already passed. To switch, each person runs `/model` in Claude Code and picks another model.